**What do I give up by letting a provider host the browser for my Claude agent? It looks like much less ops work.**

Mainly control over the network and the host. With a hosted browser behind the beta browser toolset in the Claude Python or TypeScript SDK, the provider controls egress (the browser's outbound connections) and host isolation. Your own egress policy doesn't apply on their side, which leaves the driver's request hook as your only check on the browser's requests. Find out what the browser's network can reach before you rely on it.

Ask about recording too. If the provider records sessions, that recording is another copy of everything Claude saw and typed, and it falls under the provider's retention terms.